The Norton plugin for Claude does more than check suspicious content for scams. Norton's listing states that users can also ask it everyday questions in four areas: security, privacy, identity protection, and device performance. The answers arrive in the Claude chat where the user is already talking, and the listing calls them "trusted answers".